**Q: Could Ask Aya feed into NDWA's policy or campaign work, and wouldn't that put workers' privacy at risk?**

The National Domestic Workers Alliance (NDWA) sees that use as possible, on a condition. Alistair Stephenson, its Chief Strategy and Impact Officer, told Anthropic that, "done safely and responsibly," Ask Aya can help NDWA understand the patterns workers are facing across the economy. Stephenson said this could strengthen NDWA's campaigns, policy work, and standards-setting without compromising individual worker privacy. Ask Aya is NDWA's Claude-based support tool for domestic workers. In the same conversation, senior director of product Laura Liibbe said NDWA deletes user conversation data after seven days and anonymizes and aggregates conversations for impact analysis.